**Q: Which ID goes in `toolUseID` when I confirm a paused tool in Claude Managed Agents? Also, do I have to close the PHP stream before replying?**

Use the `id` of the tool-use event that asked, which is `$event->id` in your loop. The stream can stay open: you send the confirmation from inside the `foreach` and keep reading.

```php
use Anthropic\Beta\Sessions\Events\ManagedAgentsUserToolConfirmationEventParams;

$client->beta->sessions->events->send(
    $session->id,
    events: [
        ManagedAgentsUserToolConfirmationEventParams::with(
            result: approve($event) ? 'allow' : 'deny',
            toolUseID: $event->id,
        ),
    ],
);
```

`result` is either `'allow'` or `'deny'`. `approve()` is a function you write yourself: it asks a person or applies your rule, and it denies when the run is unattended. This code needs PHP SDK 1.0.0 or later, as earlier versions require a `type:` argument on most `::with()` calls.